OpenTelemetry tracing of Claude's Messages API is available on seven platforms: the Claude API, Claude Platform on AWS, Claude Models on Google Cloud (Anthropic managed), Claude Models on Google Cloud (Google managed), Amazon Bedrock, Amazon Bedrock (bedrock-runtime) and Microsoft Foundry. All Claude models are covered on each. OpenTelemetry is a vendor-neutral standard that records a request as a trace, which can be viewed in an existing observability platform.